**Q: `embed_documents` or `embed_query`? I see both on LangChain's Voyage embeddings object and can't tell which goes where in a Claude RAG agent.**

Use `embed_documents` when indexing and `embed_query` when searching. That is how the Claude Cookbook tutorial "Claude RAG agents with LangChain v1", published March 14, 2024, split them in Python with `langchain-community` 0.0.27:

```python
from langchain_community.embeddings import VoyageEmbeddings

embed = VoyageEmbeddings(voyage_api_key="<YOUR_VOYAGE_API_KEY>", model="voyage-2")

embeds = embed.embed_documents(texts)  # list of chunks, for indexing
xq = embed.embed_query(query)          # one search string, for retrieval
```

`embed_documents` receives a list of document chunk texts, and the tutorial upserts the resulting vectors into Pinecone in batches of 100. `embed_query` receives one query string inside the agent's `arxiv_search` tool, and its vector is passed to the Pinecone index's `query` method as `vector=xq`. One `VoyageEmbeddings` object handles both jobs.